**Q: The sentry-autofix quickstart ignores `claude-lock.json`, but for our team's own project I think we should check it in. Am I reading that correctly?**

You are. `claude-lock.json` is the lockfile where `ant apply` records the IDs of the Claude Managed Agents resources it manages, and the sentry-autofix app reads it. The quickstart in anthropics/claude-quickstarts ignores the file because those IDs belong to the organization of whoever runs the setup. For your own project, its README gives the opposite advice: commit the lockfile, so that teammates and CI update the same resources.